# Troubleshooting: 404 or 400 from Get Connector Request Block

**Symptom.** A call to the Claude API endpoint `GET /v1/organizations/connector_request_blocks/{directory_connector_id}` fails. This endpoint reads a Connector Request Block, which stops an organization's members from asking for one directory connector.

**First, confirm eligibility.** The endpoint is part of the Connectors API, a beta limited to Claude Enterprise organizations. A Claude Platform (Claude Console) organization cannot use it, nor can an organization that has HIPAA readiness enabled.

**If the status is 404,** work through these causes:

1. *The beta header is absent.* Each request needs `anthropic-beta: ce-connectors-2026-09-16`. Leaving it out produces a `404` just as though no such endpoint existed.
2. *The key named an organization other than its own.* Only a `read:compliance_org_data` or `read:org_audit` key created for all of a parent organization's linked organizations can target another organization through the `organization_id` query parameter. Every other key may pass only its own organization's ID, and a different one yields a 404.
3. *The target is outside the parent.* Even with a parent-wide key, an `organization_id` that is not a child of the key's parent returns a 404.
4. *The target lacks the Connectors API.* An `organization_id` for an organization where the API is not available also returns a 404.
5. *Nothing is wrong.* The endpoint answers `404` when the connector simply is not blocked.

**If the status is 400,** inspect the format of `organization_id`. A value that is neither a UUID nor an `org_`-prefixed ID is rejected with a 400.